Content scans in the Claude Plugins API cannot be requested on demand, and reading a version through the API never starts one. For an organization-owned plugin in a `manual` marketplace, the same files can be uploaded as a new version, which gets a scan of its own. The other way to rescan the same files is a retry in claude.ai, if one is offered. When neither way is open, contact support.